A developer maintains an internal catalog page that lists each Claude Platform setting her company's note-taking app uses, with a column for data handling status. She has just made the title generator, which runs on Claude Haiku 5.5, reply without reasoning first, and the new row is blank.

The setting is turning off thinking, here `thinking.type` `disabled` on the Messages API. It is eligible for zero data retention, with restrictions that apply to Covered Models. It is also HIPAA eligible. The applicable endpoint is `/v1/messages` with `thinking`.

One exception belongs in the HIPAA entry. Thinking titles are not HIPAA eligible, and a HIPAA-enabled organization gets a 400 error on any request that sends the `thinking-display-titles-2026-12-01` beta header.